**Q: Is bumping `anthropic` to 1.x a one-line change in `pyproject.toml`, or does packaging need more than that?**

It takes three changes. First, move the `anthropic` requirement for the Python SDK to 1.x, written in whatever pin style the project already uses. Check what is published before you write the pin, and pick the newest 1.x release:

```bash
pip index versions anthropic
```

Second, regenerate the lockfile (`uv.lock` or `poetry.lock`, for example) so that it matches the new requirement. Third, raise the project's minimum Python version and its CI matrix to 3.10 or later, since 3.10 is the lowest version that 1.x supports. Dropping older interpreters is a decision for the project's owners, so propose that edit as a separate hunk that they can review apart from the dependency bump.